**`screenshot` defines the coordinate system for `left_click`**

`screenshot`, in a Python driver for the Claude SDK's beta computer toolset, returns a base64 PNG, and Claude's coordinates are pixel positions within that image. `left_click` receives them in `input.coordinate` as `[x, y]`, or gets `None` to click at the cursor. `input.text` names a modifier to hold, such as `"shift"`. The method returns nothing, and Claude reads "Clicked." Here `self.display` is your own desktop wrapper:

```python
def screenshot(self, context, input) -> BetaScreenshotResult:
    data = self.display.png_base64()
    return BetaScreenshotResult(data=data, media_type="image/png")

def left_click(self, context, input) -> None:
    self.display.click(input.coordinate, input.text)
```